A short-term Amazon Bedrock API key is a bearer token for Claude in Amazon Bedrock (`bedrock-mantle`) with three defining properties:

- **Lifetime:** up to 12 hours, or until the AWS session that generated it ends, whichever comes first.
- **Region:** it works only in the AWS region where you generated it.
- **Permissions:** it carries those of the IAM identity that generated it.

Twelve hours is therefore an upper bound, and an earlier end of the generating session cuts the key's life short.